**Where the email-agent demo keeps action templates and logs**

Action template files for the email-agent demo (anthropics/claude-agent-sdk-demos, Actions Specification v2) belong in `agent/custom_scripts/actions`, and records of executed actions land in `agent/custom_scripts/.logs/actions`. Because each location is resolved against `process.cwd()`, the directory the process runs from decides where they point. The log folder does not have to be made by hand: constructing the TypeScript `ActionsManager` class triggers a check that creates it, parent folders included, if it is absent. That check is `ensureLogsDir()`:

```typescript
private async ensureLogsDir() {
  if (!existsSync(this.logsDir)) {
    await mkdir(this.logsDir, { recursive: true });
  }
}
```